**Getting a skill used at the right moment**

Whether Claude picks up a skill, a package that extends its capabilities, depends on the skill's metadata, says the skill-creator guide preserved in the plugin-dev plugin for Claude Code. An author should state specifically what the skill does and the situations that call for it, and should prefer the third-person "This skill should be used when..." over "Use this skill when...". The metadata in question is the `name` and `description` in SKILL.md's YAML frontmatter. The guide's own frontmatter follows the pattern:

```yaml
name: skill-creator
description: Guide for creating effective skills. This skill should be used when users want to create a new skill (or update an existing skill) that extends Claude's capabilities with specialized knowledge, workflows, or tool integrations.
```